`ZOOM_SUBSCRIPTION_ID` is the persisted subscription identifier that a Zoom WebSockets integration uses to reconnect to or resume a subscription. The websockets skill in the partner-built Zoom plugin for Claude (anthropics/knowledge-work-plugins) lists it as needed after setup. It does not come from the Zoom Marketplace UI. The subscription create API response returns it, and the app stores it after calling the subscription API.

```
ZOOM_SUBSCRIPTION_ID
```